In Claude Code versions earlier than v2.1.265, customizing the system prompt and having it recorded did not go together by default. A launch that supplied its own prompt text, whether replacing the default or appending to it, disabled the recording that normally preserves the prompt from a conversation's first request. The way to retain recording on those releases was to pair the system prompt flag, for example `--system-prompt-file`, with `--system-prompt-snapshot on`.